**Q: I'd like a confirmation step before my agent runs a web search. How is that expressed in Terraform for a Managed Agents agent on Amazon Bedrock?**

Use `permission_policy`. In the `anthropic_beta_bedrock_agent` resource of the Anthropic Terraform provider, both the `web_search` and `write` tool configs accept this optional attribute, which controls whether tool calls are auto-approved or require confirmation. The `web_search` policy offers three options: `always_allow`, `always_ask` and `auto`. None of them has nested attributes, so each is written as an empty object.

```terraform
web_search = {
  permission_policy = { always_ask = {} }
}
```

The block sits at `tools.agent_toolset_20260401.configs.web_search.permission_policy`. To use another option, replace `always_ask` with `always_allow` or `auto`.